An on-call engineer has now corrected Claude twice for blaming the build cache when a flaky runner was at fault, and wonders whether replying in the thread again is enough. Anthropic's On-Call Kit (anthropics/oncall-kit) states one rule that runs through everything: "when a diagnosis is wrong, fix the playbook that produced it, not just the answer." A one-off miss gets corrected in the thread. A repeated miss signals that a playbook file, the reference Claude loads for that kind of failure, needs amending. Since this mistake has recurred, the engineer should edit the matching playbook rather than only replying once more. The kit credits the idea to the migration kit, anthropics/code-migration-kit-with-claude-code on GitHub.